To keep a Claude plugin installable in claude.ai chat and Cowork, leave executables out of a top-level `bin/` directory, because their presence makes both surfaces turn down the entire plugin even though Claude Code accepts it. Other Claude Code-only parts are safe to include. A plugin that carries LSP servers, output styles, themes, or `settings` has those pieces skipped in chat and Cowork, and they take effect when the plugin is loaded in Claude Code.